**How to get started with the Claude commerce agent blueprint**

Anthropic publishes an open blueprint for building commerce agents on Claude. It is a single forkable repository of the company's best practices from commerce teams, holding a consumer agent, a merchant agent, four vertical implementations, and a Claude Code plugin for wiring everything to your own catalog.

1. **Fork the repository.** This is the starting point for the choices that follow.
2. **Choose an agent type.** The options are the customer-facing consumer agent and the internal merchant agent.
3. **Choose an industry.** Reference implementations for retail, travel, telecom, and entertainment ship with the repository. Treat them as starting points, since the agent pattern isn't limited to any of the four.
4. **Choose how to build.** The repository has reference implementations for Claude's frameworks.
5. **Work through the setup flow.** It covers three questions: where the agents run, which systems they connect to, and which workflows you want to change. Begin with the skills that match your surface; the others can be left aside.
6. **Use the Claude Code plugin.** Found in the repository, it takes the blueprint and the reference implementation that you chose and lets you start building in Claude Code.

On timing, Anthropic's Claude for commerce page ties this process to the holiday season. It says that companies which fork the repo and make these choices can "go live before code freeze to capture this year's holiday traffic in weeks." That schedule is Anthropic's claim.